**A job that runs every half hour against a cached Claude prompt**

A scheduled script calls the Claude API every 30 minutes with the same large system prompt. That gap is longer than 5 minutes, the lifetime a cache entry gets when none is specified, but shorter than 1 hour, the longer lifetime a request can ask for. The setting that selects the hour is the `ttl` (time-to-live) key in `cache_control`, with the value `"1h"`.

```python
import anthropic

client = anthropic.Anthropic()

response = client.messages.create(
    model="claude-opus-5-6",
    max_tokens=16000,
    system=[{
        "type": "text",
        "text": "You are an expert on this large document...",
        "cache_control": {"type": "ephemeral", "ttl": "1h"}
    }],
    messages=[{"role": "user", "content": "Summarize the key points"}]
)
```